The CLAUDE.md in Anthropic's single agent loop kit, which guides Claude's work in that repository, includes a rule about spending. It reads: "Anything that calls a real model spends money. Say how big the run is and get a yes first." Claude thus has two things to do before it starts such a run: tell the person the size of the run, and obtain their agreement to go ahead.